**Q: I tried `/ip-legal:invention-intake` and it sent me to an interview instead of screening anything. Why would that happen?**

The `invention-intake` skill in Anthropic's ip-legal plugin (anthropics/claude-for-legal) begins by reading your practice profile at `~/.claude/plugins/config/claude-for-legal/ip-legal/CLAUDE.md`. If that file contains `[PLACEHOLDER]`, the skill stops and directs you to `/ip-legal:cold-start-interview`, the interview that writes the profile. A second condition also diverts the screen. When the profile shows a trademark-only or copyright-only practice with no patent practice, the skill says that it is the wrong tool and routes you elsewhere.